Where do the generated certificates end up? The question comes from an animation studio's engineer, who runs a render-queue MCP server on a workstation today and will move it to a Kubernetes cluster next month.

In MCP tunnels on Claude Platform, in research preview, the `--output` flag decides. Both `setup init` and `setup renew-cert` accept it, in one of two forms: `dir:/path` for a directory, or `k8s-secret:NAME` for a Kubernetes secret.

On the workstation the flag is required, because the command is not running in a Kubernetes pod:

```bash
docker compose run --rm setup renew-cert --output dir:/path
```

Inside a pod, the command auto-detects Kubernetes and defaults to `k8s-secret:mcp-tunnel`. A Helm install differs from that default: the chart passes `k8s-secret:<release>`, so after the move the engineer should look for a secret named after the Helm release.